**Q: I'm assuming the parent channel level in the Claude Tag Terraform resource's `sources` has a field called something like `parent_channel_id`. Is that right?**

No, the field keeps the name `slack_channel_id`. In the Anthropic Terraform provider's `anthropic_beta_claude_tag_slack_channel` resource, `sources` reports the settings level that each setting comes from, and `slack_parent_channel` is one of those levels. It has a read-only String attribute, `slack_channel_id`, which holds the parent channel's identifier and starts with `slch_`. Two example paths:

```
sources.enabled.slack_parent_channel.slack_channel_id
sources.environment_id.slack_parent_channel.slack_channel_id
```

The `slack_channel` level uses the same attribute name and the same prefix for the channel's own identifier. What tells the two apart is the enclosing object: under `slack_parent_channel`, the value identifies the parent channel.